The clinical-trial-protocol-skill in Anthropic's life-sciences repository has an orchestrator, the top-level instruction file that coordinates its subskills (the individual step files). The orchestrator tells Claude to follow what it labels a "SIMPLE START approach". Claude is to display the welcome message first, then ask the user to confirm they are ready to proceed and wait for a yes or no answer. After that, it is to jump directly into the full workflow logic and run the subskills automatically, one after another.